Once a message batch exists on Claude Platform on AWS, four IAM actions determine what a principal can do with it. Reading its metadata and fetching `GET /v1/messages/batches/{id}/results` both fall under `GetBatchInference`. Canceling through `POST /v1/messages/batches/{id}/cancel` takes `CancelBatchInference`, and removal through `DELETE /v1/messages/batches/{id}` takes `DeleteBatchInference`. Enumerating batches at `GET /v1/messages/batches` uses the one plural name in the group, `ListBatchInferences`.